**Recipe: testing whether a longer Claude prompt cache TTL is worth pursuing (Python)**

**Goal.** Put an upper bound on what a longer cache time-to-live (TTL) could gain for an application on the Claude API that logs when requests were sent but keeps no token usage.

**Ingredients.** Request timestamps in seconds, the list of cache TTLs that the target platform offers, and the monthly bill total if someone can report it.

```python
def walk(timestamps, ttl_seconds):
    ordered = sorted(timestamps)
    hits = 0
    for previous, current in zip(ordered, ordered[1:]):
        if current - previous <= ttl_seconds:
            hits += 1
    return hits / len(ordered)

def compare(timestamps, offered_ttls):
    return {ttl: walk(timestamps, ttl) for ttl in offered_ttls}
```

**Why the comparison is with the previous request.** A cache read refreshes the entry, so the clock restarts on each hit. Measuring from the original write would undercount hits in a long run of closely spaced calls. A gap exactly equal to the TTL counts as a hit, hence `<=`.

**Reading the result.** Suppose the shorter TTL gives 58% and the longer gives 81% (illustrative numbers). The 23-point difference is the ceiling of the longer-TTL lever on this application's real traffic. A difference near zero means the longer duration has little to offer.

**Reporting it.** Converting hit-rate points to savings requires the cache-read price, which differs by model. When the only spend figure is a reported bill total, state the ceiling as a share of that bill, with dollars in parentheses: "up to 6% of the current bill (~ $240 at your reported $4,000/mo)".